**Porting note: one beta history inspector, two languages**

A debugging tool prints each message of a conversation typed as `BetaMessageParam`. It exists in Python (`anthropic` 2.0.0) and in TypeScript (`@anthropic-ai/sdk` 1.0.0), both targeting Claude API version `2026-10-21`. In both SDKs the beta system message differs from user and assistant messages in two ways: it alone has `clear_at` and `output_config`, and its `content` is optional.

**Missing content.** In Python, pyright reports `message["content"]`. Either fix satisfies it, and the issue is type checking only:

```python
content = message.get("content")

if message["role"] != "system":
    content = message["content"]
```

In TypeScript, the `content` of a `BetaMessageParam` can be `undefined`, so test for an array:

```typescript
const types = Array.isArray(message.content) ? message.content.map((block) => block.type) : [];
```

**System-only keys.** Python's checker rejects `clear_at` or `output_config` on a user or assistant dict, since they belong to `BetaSystemMessageParam`. TypeScript code must check `role` before it reads either property from a message of any role.

**Rewriting content.** The TypeScript inspector can replay a message with edited blocks. A system message accepts a string or text blocks, with `tool_addition` and `tool_removal` blocks added in `beta`, and an image block there does not compile. A bare `{ ...message, content: blocks }` therefore gains a guard, here shown on the non-beta type:

```typescript
const copy: Anthropic.MessageParam =
  message.role === "system" ? message : { ...message, content: blocks };
```